`ListUnfinishedMultipartUploads`, `ReadInventoryManifests`, `ListInventoryReports`, `ReadBucketTags`, `ReadIntelligentTieringConfiguration` and `DescribeBucketKey` are statements in the Enterprise Frontier Safeguards (EFS) CloudFormation storage template that Anthropic did not use when the file was written. They are included so that a later use requires no update. The same reasoning covers the roles: every stack gets all seven, used or not, so a later decision about what the S3 bucket holds leaves the stack untouched. No role among them is able to write, change or delete the customer's review responses.